Midway through setting up Claude Code, an analyst named Grace is shown a code and then a question about confirming a sign-in. She isn't sure which answer is right.

Her organization manages Claude Code from the Enterprise Admin Console, and its Microsoft Entra ID sign-in flow is `device-code`. The same steps apply when the flow is empty. Grace enters the code from Claude Code on Microsoft's page in her browser, and Claude Code then asks her to confirm. She selects "Yes, continue" only if Claude Code shows her own account, or if it shows no account and she entered the code herself. Otherwise she selects "No, cancel".

Developers who use VS Code do this sign-in from a terminal:

```text
claude auth login --organization-gateway
```

There, typing y and pressing Enter stands for "Yes, continue", and pressing Enter alone stands for "No, cancel".